Routine questions at a moving company, such as changing the number of boxes on a booking, sometimes stay open for days. A developer has just connected a Claude-based router to the ticketing system and wants to learn whether tickets now close sooner, counting the whole life of each one.

Average handling time is the relevant success criterion. It measures how long a ticket takes to resolve from start to finish, and efficient routing can reduce it significantly.

Many organizations aim to keep the average under 24 hours for non-critical issues. That condition matters: the figure applies to tickets like the box-count change, so the developer separates non-critical tickets before comparing against it. Benchmarks also vary widely by industry and by complexity, which is why the developer agrees on the exact threshold with the support team instead of treating 24 hours as universal.